**Q: I'm new to the organization side of the Claude API. How do I tell it about an OpenTelemetry destination, and where do those endpoints live?**

The Claude API groups these endpoints under the name Telemetry Destinations, and all of them sit beneath the path `/v1/organizations/telemetry_destinations`. To register an OpenTelemetry destination for your organization, send a `POST` to that base path:

```
POST /v1/organizations/telemetry_destinations
```

The registered destination belongs to the organization. Once it exists, the other operations, such as retrieving, updating, deleting and testing it, use paths under the same prefix that include the destination's identifier, written as `{destination_id}`.